Ravi runs support for a small startup. The first draft of his reply to an unhappy customer is accurate, but it is stiffer than he likes, and he also needs to brief his engineers and chase the customer if no answer comes.

The last step of the /draft-response skill in Anthropic's customer-support plugin (anthropics/knowledge-work-plugins) tells Claude to offer iterations after presenting a draft. The offers are to adjust the tone (more formal, more casual, more empathetic, more direct), add or remove specific points, make it shorter or longer, draft a version for a different stakeholder, draft the internal escalation note, or prepare a follow-up message. That last offer is worded "Should I prepare a follow-up message to send after [X days] if no response?" Ravi can accept the casual tone, the escalation note and the follow-up.